**Q: I exported every session the list returned. Am I safe to delete the project?** New projects experience, Claude Enterprise, Compliance API.

**A:** Not quite. The session list can leave out some older sessions, and Delete project can still remove those. Sessions are also just one of three places to export from. The second is the project's attachments. The third is the chats of the project's owner, because the delete can affect chats in any project or none. Find those with List chats, passing the owner's ID in `user_ids[]` and omitting `project_ids[]`:

```
GET /v1/compliance/apps/chats?user_ids[]={user_id}
```

Finish all three exports before you call Delete project, as a successful delete is permanent.